Eligible, with restrictions for Covered Models: that is how Claude Platform classifies `/v1/messages/count_tokens` under one of its two data handling headings for the endpoint. The endpoint serves token counting, the step of measuring a prompt before sending the request. The heading in question is zero data retention, abbreviated ZDR, and the Covered Models caveat means the eligibility is not unconditional across models.